At a mid-sized investment bank, the analysts want an assistant they can install on their own today. The platform team wants the same assistant running behind the firm's workflow engine. Priya, who leads the platform team, worries about keeping two copies of the instructions in step.

Anthropic's financial-services repository on GitHub (anthropics/financial-services) avoids the duplicate. Every agent in it ships two ways: as a Claude Cowork plugin that analysts install, and as a Claude Managed Agent template that a platform team deploys behind its own workflow engine. It is the same agent with the same skills on either surface.

The templates live in the `managed-agent-cookbooks` directory. Each directory inside it is a deploy manifest that references the canonical system prompt and skills from the matching plugin. Priya's deployment and the analysts' plugin therefore draw on one source of truth.